**Q: New to this. How does Claude's browser tooling locate something like a shopping site's buy button on a page?**

The Claude API's beta browser toolset has a `find` action for this, with input type `BetaBrowserFindInput`. It takes a natural-language description, such as "search bar" or "add to cart button", and finds the elements that match. The result holds up to 20 matches, each with an element reference: a string like `"ref_7"` that identifies an element on the page. Those references can then serve as the target of other browser actions, such as `form_input` or `file_upload`. Because of the limit, a single `find` call never returns more than 20 matches.